Henrik runs IT for a publisher. He wants Claude in the editors' Slack channel to read only the documentation pages across the company's subdomains, and he was about to list each address by hand.

A single domain entry in a Claude Tag bundle does it. A domain entry allows or blocks a host, and he adds it through the Claude Tag API (beta, Claude Enterprise plans) with `POST /bundles/{bundle_id}/domains`. Its `match` object has four fields that narrow or widen it:

- `hosts`: hosts such as `example.com`, or `*.example.com` for its subdomains. It is required for both allow and block entries.
- `methods`: HTTP methods.
- `ports`: port numbers.
- `path_patterns`: regular expressions for the path, such as `^/docs/`.

```json
{
  "match": {"hosts": ["*.example.com"], "path_patterns": ["^/docs/"]},
  "action": {"type": "allow"}
}
```

Omitted fields take defaults, which for an allow entry are `GET`, `HEAD` and `OPTIONS` on port `443`.